`Variant.suspicious` takes an object with one string property, `note`. It is optional in the hillclimb/v2 `state.json`, where a `Variant` is one of the versions compared in an eval. When the field is present, the renderer that builds `report.html` shows a WARNING badge together with a tooltip for that variant.

```json
{
  "id": "v2",
  "suspicious": { "note": "Score jumped more than the edit explains." }
}
```